The follow-up request for a mixed tool turn on the Claude API, where Claude called an Anthropic-run server tool and client tools together, adds a user message made only of `tool_result` blocks. Run the client tools and supply one block per client `tool_use` block:

```json
{
  "role": "user",
  "content": [
    {
      "type": "tool_result",
      "tool_use_id": "toolu_01PjgRJLbXrXEMZwDNYLnBqk",
      "content": "Linux demo-host 6.8.0-52-generic x86_64 GNU/Linux"
    }
  ]
}
```

Keep the `tools` array the same. If the waiting server tool, here `web_fetch`, is no longer defined, the request fails with a 400 whose message ends ``but no `web_fetch` tool was provided``.